**updated_at and created_at in List Code Artifacts**

`updated_at` on an Artifact and `created_at` on an entry in its `versions` array are the timestamps in a List Code Artifacts response (`GET /v1/compliance/apps/code/artifacts`) from Anthropic's Compliance API. The first records the Artifact's last update and the second records when a version was published. In the sample response both are date-time strings in UTC with microsecond precision: `2025-03-14T09:05:17.456789Z` and `2025-03-12T18:22:41.123456Z`. Either field can be null, and `updated_at` is null for Artifacts published before that field was recorded.